The beta browser use and computer use classes in Anthropic's Python and TypeScript SDKs are used by subclassing. After creating the subclass, the developer adds one method per tool. Those methods drive the developer's own browser or desktop automation. The Claude changelog set out these two steps on October 7, 2026.